**`slack.workspace_id` on a Claude Tag workspace**

`slack.workspace_id` is a field of the Slack workspace object that Claude Tag returns through the beta Claude API. It holds Slack's own identifier for the workspace, which starts with `T`, for example `T0123ABCD`. It is a different value from the object's top-level `id`, which starts with `slws_`.

```json
"slack": {
  "workspace_id": "T0123ABCD"
}
```